**`setting_changed` and `check_passing` on automatic controls**

`setting_changed` is an attestation `state` in the Claude Compliance API Security posture response. It means the check now fails on a value other than the one whose risk was accepted, or the accepted risk was already recorded as ended. `check_passing` means the check passes, which leaves no risk to accept. An attestation on an automatic control is out of effect whenever the check reads a value different from the one it was saved on. If several reasons apply, the order is `check_passing`, `setting_changed`, then `review_due`.